A designer at Anthropic has been offered some weekend consulting work. He wonders what he has to tell the company and who will decide whether he can accept.

He uses the Outside Business Activity Request Form, which Anthropic's legal team built for conflict-of-interest (COI) review. The form asks for three things: his department, his manager, and a description of the proposed activity.

Claude then analyzes the submission against the COI policy framework. It sends a recommendation to lawyers via Slack for approval. Claude's output is a recommendation, and approval rests with the lawyers who receive it. Anthropic built the workflow because its employment lawyers had been spending significant time on routine COI form reviews.